To keep a recipe app's cookbook-chapter agent working, a developer has been telling it to write no more than a page at a time. Longer output fails. The company's relay collects the model's whole reply before passing any of it on, although the server expects it to arrive gradually.

This is buffering in the model gateway of a self-hosted Claude Managed Agents server whose replies stream. When only long replies fail with streaming on, the fix is to turn off buffering in the gateway. A reply held past `limits.stream_idle_timeout` (5 minutes by default) is retried until the turn fails, and each attempt might be billed.

If buffering can't be disabled, turn off streaming. Raise the read timeouts of the gateway and its proxies to match `limits.model_call_timeout` (20 minutes by default), use the `gateway` provider after removing settings that it doesn't accept, set `inference.gateway.streaming` to `false`, and apply the change.